**What are the different service levels on the Claude API? I'm trying to work out where my workload fits.**

Anthropic offers three service tiers on the Claude API, meant to balance availability, performance and predictable costs. Service tiers are a legacy feature.

- **Priority Tier** is available only to organizations that already hold a capacity commitment. New commitments are no longer sold.
- **Standard** is the default tier. It covers everyday use cases, both while you pilot and as you scale.
- **Batch** is best for asynchronous workflows that can wait for results, or that benefit from running outside your normal capacity.

Without an existing commitment, an everyday application runs on Standard, and work that nobody is waiting on is a good candidate for Batch.